An accuracy figure of 99% came up consistently when independent translation professionals, all native speakers, audited batches of translated merchant content in multiple language pairs. The audits are how one e-commerce translation platform validates what Claude produces for Shopify stores. That platform is Reversia, which reported the number in Anthropic's case study, at a time when it used Claude Sonnet 4.6 for primary translation.